A Qt developer at a robotics lab receives video frames from a Zoom Video SDK session on Linux and would like to pass them straight to a widget. She asks whether a color conversion step can be skipped.

The Zoom plugin's Linux Video SDK guide lists YUV-to-RGB conversion as required for rendering. The SDK's Raw Data Pipe delivers YUV420 frames, with brightness and color in separate Y, U and V planes, while most UI frameworks expect RGB or RGBA. The conversion belongs between receiving a frame and drawing it. The guide supplies a function based on the ITU-R BT.601 formula, with this signature:

```cpp
void ConvertYUV420ToRGB(char* yBuffer, char* uBuffer, char* vBuffer,
                        int width, int height, unsigned char* rgbBuffer)
```

She calls it for every frame and renders the filled `rgbBuffer`.